New sessions on Linux SSH hosts could begin working in a hook's folder once Claude Desktop v18.57950.1 shipped on 2026-12-08, provided Worktree was on. Administrators of third-party (3P) deployments had reason to review the hooks on their hosts, because the behavior came enabled for Bedrock, Vertex AI, Foundry and most gateways without the Admin Console. Those who did not want it could list `EnterWorktree` in `disabledBuiltinTools`. The hook type involved is `WorktreeCreate`.